**Q: I had Claude Code change the commander prompt in "Ship Your First Managed Agent" partway through a chat. Shouldn't my open session pick up the new prompt straight away?**

It won't. According to the workshop's CLAUDE.md, sessions that are already running keep what they started with, so you need to start a new session to see the change.

Optional changes take effect on the next dashboard rerun or `check.py` run, and each kind has its own result in Claude Managed Agents:

- A changed prompt, such as `prompts/commander.md`, becomes a new agent version.
- A changed skill folder becomes a new skill version.
- A changed `memory-seed/` directory becomes a freshly seeded memory store.

For your prompt edit, rerun the dashboard or run `check.py` so that the new agent version is created, then begin a fresh session.